**Runbook: gates to pass before inviting early customers to approve again**

*Applies to:* Linked billing apps (Claude Platform OAuth, beta) with customers whose only approved scope is the deprecated `org:billing_attribution`. Linked billing charges a customer's Claude usage in your product to that customer's own Claude organization. *Goal:* each of these customers ends up with OAuth tokens of their own. *Access:* the Console steps need the Admin role in your Claude organization.

**Gate 1: permissions.** Open the app's **Permissions** tab in the Claude Console and confirm two switches.

- `billing:attribution`, listed under **Billing**, is on.
- **Offline access** is on.

One without the other doesn't pass. A scope change also takes a few minutes to reach `auth.claude.com`, which answers `invalid_scope` in the meantime, so wait and resend if an early request is refused.

**Gate 2: workspace.** Confirm that the app has a default workspace. This is where requests sent with a customer's own access token run, and it has to be in place before the customer approves.

**Gate 3: connection left intact.** Check that no script or support step unlinks the customer beforehand. The move is a repeat of the approval that the customer gave when first linking, and it uses the user profile that they already have.

**Go.** With all three gates passed, send the customer to approve the app again, requesting this scope string:

```
billing:attribution offline_access
```

**After the approval.** The code exchange returns a new connection ID. Store it in place of the earlier one.

Stop and fix the app's configuration if gate 1 or gate 2 fails, because both are prerequisites for the approval that gives the customer tokens.